Marisol illustrates children's books and has started using AI for early sketches and brainstorming. She wants some structured learning aimed at creative people, and she would like something at the end that marks that she finished. Before committing, she wonders how heavy the final assessment is.

Claude Academy has a course built for her field, titled "AI Fluency for creative work". The assessment is small: the course has one course quiz, labeled Quiz 1 of 1, and Claude Academy lists it at 6 minutes. After the quiz, the next item in the course is the completion badge. Marisol can find the course under Courses on Claude Academy at academy.claude.com, work through the lessons, take the single quiz, and then move on to the badge step that closes the course.